**What risks and questions does the gap-surfacer attorney brief actually list?**

The attorney brief is what the gap-surfacer skill, in Anthropic's regulatory-legal plugin, gives a non-lawyer who wants to close a gap or certify compliance but has not yet reviewed it with an attorney. Under what could go wrong, it names three risks: an overbroad certification, an unresolved residual obligation, and an inconsistent prior position.

It also suggests three questions for the attorney. Is the gap truly closed? Should the company risk-accept it with a rationale instead, meaning a documented decision not to fix it? And is outside-counsel concurrence needed? These items sit alongside the brief's description of the gap and of what the proposed resolution does and does not cover.